A teaching assistant is preparing setup notes for a workshop where participants will pull live web data into Claude Code. She wants to know what each person needs beyond installing the plugin, so nobody gets stuck at the start.

The Tavily plugin for Claude Code has two setup requirements on top of installation. First, it requires a Tavily API key, which comes from tavily.com. Second, after installing the plugin, the user must authenticate with the Tavily CLI, the command-line tool that powers the plugin's search, extraction, crawling and research skills. Her notes therefore tell participants to obtain a key from tavily.com, install the plugin, and then authenticate with the Tavily CLI before trying a command such as `/tavily-search`.